**Q: Linking a Bedrock project to a user profile for EFS asks for an application token. How do I get one, and can I generate it today and use it tomorrow?**

Tomorrow is too late, since the token lasts about an hour. Linking a project to an end customer's user profile for Enterprise Frontier Safeguards (EFS) on Amazon Bedrock takes a new token issued for that project, so request it shortly before you make the link:

```bash
aws bedrock start-trusted-access-program-project-application \
  --program-identifier anthropic-efs \
  --project-identifier "$PROJECT_ID" \
  --region us-east-1
```

`PROJECT_ID` is the ID that AWS returned when you created the project, and the program identifier here is `anthropic-efs`. The value you need is `applicationToken` in the response; store it in the `APPLICATION_TOKEN` environment variable.